**Q: My habit with credentials is to kill the old one as soon as the new one exists. Any reason not to do that with a Claude Enterprise MCP tunnel's connect token?**

Yes, it would take installs offline. An install of the tunnel stack disconnects when the connect token that it uses is revoked, so revoking early cuts off every install that hasn't yet moved to the new token.

In a routine replacement, the Owner creates the new token, hands it over and leaves the old one active. You then switch the installs, and the Owner revokes the old token once no install uses it. This order is for planned replacement; a leaked token calls for the leaked-credential procedure instead.